A DOCX initiation report that comes in under 30 pages is not ready, and the rule is to stop and add more content. The full target is 30-50 pages holding 10,000-15,000 words, 25-35 charts embedded as PNG/JPG image files, and 12-20 comprehensive tables, with these visuals spread through the report instead of collected at the back. Those ranges are set by the quality checklist of the initiating-coverage skill, part of the equity-research plugin in Anthropic's anthropics/financial-services repository.